Daffy MCP has two conditions of use, both stated in its Claude marketplace listing. The user needs a Daffy account (daffy.org), and the plugin is available to Daffy members in the US. Daffy is a donor-advised fund, one account for all of a person's giving, and the plugin lets members check their fund, donations and charities from within Claude.